**Q: Zoom Cobrowse `sessionEnded`: it hands my callback a session object like `sessionStarted` does, yes?**

It doesn't. The `sessionEnded` event fires when the session is terminated, and its callback takes no arguments. The Cobrowse SDK API reference in the partner-built Zoom plugin, kept in Anthropic's knowledge-work-plugins repository, writes the handler with an empty parameter list:

```javascript
cobrowse.on('sessionEnded', () => {
  // Session terminated
});
```

Among the five Zoom Cobrowse SDK events documented there, this is the only one shown without a parameter. `sessionStarted` passes a session object, `agentJoined` and `agentLeft` pass an agent object, and `error` passes an error object.